The placeholder `[email address]` in a case written for Anthropic support marks an address that the administrator didn't type. It shows up in drafts produced by Ask Claude in the Claude for Government admin portal. The placeholder covers only those untyped addresses, and the rest of the draft may carry data that Claude read from the portal. All of that text leaves the FedRAMP High boundary once the administrator pastes it into Anthropic's support chat.